**Can I invent my own role, say `readonly`, for people signing in to a self-hosted Claude Managed Agents server?**

The choices are `admin`, `developer`, and `user`. A caller receives one through two fields of the `auth.issuers` entry (the settings for one OpenID Connect issuer) that matches their token. `roles` is a list of `group` and `role` pairs, and `default_role` covers callers whose groups match no pair. Neither field has a default, and every entry needs at least one of the two.

```yaml
# inside one auth.issuers entry
roles:
  - group: platform-owners
    role: admin
  - group: app-builders
    role: developer
```

Add `default_role` only if everyone who can get a token for the entry's audience should have access.